`client.beta.sessions.create` in the Python SDK starts a Claude Managed Agents (beta) session, and the goal for graded work is not among its fields. Adding `outcome`, `rubric` or `description` there is a mistake. The call stays an ordinary one:

```python
session = client.beta.sessions.create(
    agent=AGENT_ID,
    environment_id=ENVIRONMENT_ID,
    title="Financial analysis on Costco",
)
```

The outcome, meaning the description of "done" and its rubric, always travels as a `user.define_outcome` event. It can be sent afterward through `client.beta.sessions.events.send`, or placed in the session's `initial_events` array.